A developer testing how much it costs to run long documents through a language model wants a realistic insurance rulebook to work with, but she has no real company's internal paperwork. Anthropic's claude-cookbooks GitHub repository includes one at `cost_optimization/assets/policy_manual.md`. It is sample data: an auto claims adjudication manual for Acme Insurance, a made-up company.

The manual ends with Section 8, "Regulatory & Timeline Requirements." Part 8.2 tabulates claims deadlines for eight states plus a default row for unlisted ones. Part 8.3 sets clock management rules, meaning when decision deadlines start and how delays are handled. Part 8.4 covers record retention, and 8.5 covers complaint handling.

She can use these pages as test material. The deadlines, interest rates and retention periods in them are sample content, so they should not be treated as authoritative guidance on handling real claims.